Finished messages showing up all at once, with no incremental text before them, point to one of two causes in Claude Managed Agents (beta). First check whether this particular connection asked for previews, because opting in is a per-connection choice and not a session setting. In Python:

```python
stream = client.beta.sessions.events.stream(
    session_id=session.id,
    event_deltas=["agent.message"],
)
```

If the opt-in is present and `event_start` and `event_delta` are still absent, the turn ran on a different thread. `GET /v1/sessions/{sid}/threads` identifies the one that ran.